**Before shipping a copied memory sample**

Code that routes a memory request correctly can still be unfit for production if it never inspects the path. That gap exists in the Go, PHP and Ruby samples for the Claude API memory tool, whose stores are held in memory so that each sample is self-contained. Substitute storage you control, and validate every path so that anything beyond `/memories` is refused. The routing itself keys on one value in the `tool_use` block's `input`: the `command` field.